The rivet-sdk skill in the partner-built Zoom plugin describes the lifecycle of a Zoom Rivet app in eight steps:

1. Select modules.
2. Pick the auth model by module.
3. Configure client options.
4. Register listeners.
5. Start servers.
6. Wire Marketplace subscriptions.
7. Process API calls and events.
8. Operate and upgrade.

The order places module and auth choices first, and it puts the Zoom Marketplace subscription wiring after the servers have been started.